A contractor testing a coaching app asks Zoom for a client's details, passing the client's user ID in the address with a user-level OAuth token. The reply complains about permissions:

```json
{
  "code": 4700,
  "message": "Invalid access token, does not contain scopes."
}
```

She is about to go through her app's scopes one by one. The Zoom Plugin, a partner-built Claude plugin in Anthropic's knowledge-work-plugins repository, lists this as a common error in its API Architecture reference and gives a different cause: using a `userId` with a user-level OAuth token returns error code 4700. User-level OAuth apps must use the keyword `me`, which resolves to the authenticated user. The fix given in the reference is to replace the `userId` with `me`:

```bash
GET /v2/users/me
```